The user-only rule for network drives is a security boundary in Claude Desktop on third-party (3P) on Windows. Under it, the agent cannot attach a network-drive path on its own. A user can attach one in two ways: by choosing it in the folder picker, or by clicking **Allow** if Claude Desktop asks whether the agent may access that folder. Attaching makes the folder a workspace folder that the agent can work in.